# Four mistaken beliefs about plugins and the Compliance API

**"Plugin endpoints are Compliance API endpoints."** They are not. A Claude Enterprise organization's plugins and plugin marketplaces are served by the Plugins API, which is part of the Admin API. The confusion is natural, because a Compliance Access Key can call that API's read endpoints directly. It needs the `read:compliance_org_data` scope, and the Compliance API must be on.

**"A compliance key sees only plugin names."** Its reach is wider. It can list plugins and retrieve one. It can list a plugin's versions, retrieve a version and download the files of that version. It can list a plugin's installation settings and its shares. Marketplaces can be listed and retrieved as well.

**"If the key can see installation settings, it can fix them."** Reading and writing use different credentials. An administrator who spots an unwanted setting has to switch to an Enterprise Admin API key with the `write:plugins` scope. That key is what creates, changes and deletes plugins, and what edits installation settings or a marketplace's settings.

**"Every plugin read shows up in the Activity Feed."** The Activity Feed, the event record used to audit who did what, can capture just one of these reads. When a plugin's files are downloaded from a member's personal marketplace, it can record `claude_plugin_archive_accessed`. Listing plugins, retrieving a version or viewing shares produces no activity. A team that wants a history of those other reads by its inventory job won't find it in the feed.